**Harmless posts that do not belong**

Gail moderates a forum for theme park fans. Abuse is rare there. Her real chore is removing ads and chatter about unrelated subjects, while leaving alone the members who swear a little about a rough ride.

Claude can keep a forum on topic when the prompt says what the topic is. The Claude Cookbook recipe "Building a moderation filter with Claude" (published March 3, 2024) demonstrates this with a Python guidelines string for a rollercoaster enthusiast forum, inserted into the prompt for `claude-haiku-5-5` on the Claude API:

```python
rollercoaster_guidelines = """BLOCK CATEGORY:
- Content that is not related to rollercoasters, theme parks, or the amusement industry
- Explicit violence, hate speech, or illegal activities
- Spam, advertisements, or self-promotion
ALLOW CATEGORY:
- Discussions about rollercoaster designs, ride experiences, and park reviews
- Sharing news, rumors, or updates about new rollercoaster projects
- Respectful debates about the best rollercoasters, parks, or ride manufacturers
- Some mild profanity or crude language, as long as it is not directed at individuals
"""
```

The first BLOCK line covers off-topic posts and the third covers ads. The last ALLOW line has a condition that Gail keeps: mild profanity passes only when it is not directed at individuals.